**How soon do users see settings I saved?**

*New admin here. I clicked save in the Enterprise Admin Console, where Anthropic hosts our Claude Desktop 3P configuration. Do people have to quit and reopen before the app even notices?*

They don't have to quit for the app to notice. Claude Desktop looks for configuration changes at three moments: when it launches, roughly every 10 minutes by default while it is running, and after the device wakes. A laptop left open will generally discover your change at its next periodic check, and one that was asleep checks once it wakes up.

Noticing a change and applying it are separate steps. Some settings take effect in the running app, while others need a relaunch.